A UX designer is sketching the controls beneath a list of search results in a care-coordination tool. She wants to know which jumps a FHIR server can offer, and when some of them should be hidden.

The fhir-developer skill in Anthropic's Claude for Healthcare plugin answers this in its pagination reference, which lists five link relations for a search Bundle, the resource that holds one page of results. A link relation is the label on a navigation URL. `self` is the current page URL, `first` is the first page, and `last` is the last page. Two relations are conditional: `previous` points to the previous page if the current page is not the first, and `next` points to the next page if more results exist. Her back and forward controls can follow those same two conditions.